A product manager at an educational-robotics company is writing an internal memo on why the team picked Claude Fable 5.2 (`claude-fable-5-2`). She wants to cite how Anthropic tested the model for safety, and after seeing Claude Mythos 5.2 mentioned alongside it, she starts hunting for two separate reports.

There is only one. Claude Fable 5.2 and Claude Mythos 5.2 share a single system card, a document that reports the safety evaluations and deployment decisions for both models. It is at https://www.anthropic.com/document/claude-fable-5-2-mythos-5-2-system-card. The two models are closely related: Claude Mythos 5.2 offers the same capabilities, specifications and pricing as Claude Fable 5.2, but only to organizations verified through Anthropic's verification programs, such as the Cyber Verification Program. Her memo can cite the shared system card for Claude Fable 5.2.